**An access matrix for four teams on Claude Platform**

A company wants to give each department its own workspace, which is a division of a Claude Platform organization with its own members, API keys and limits. Splitting by team this way supports cost allocation and access control. Before filling in a matrix, sort people by organization role, because that role decides which cells can be edited at all.

| Person | Organization role | How workspace access arises |
| --- | --- | --- |
| Platform owner | admin | Workspace Admin everywhere, automatically |
| Finance analyst | `billing` | Workspace Billing, automatically |
| Engineers, data scientists | developer | Added by hand, one workspace at a time |
| Support agents | user | Added by hand, one workspace at a time |

The last two rows hold the real decisions. A user or developer can be given Workspace Admin, Workspace Developer, Workspace Limited Developer or Workspace User, which lets engineering have developer access, data science have its own API keys, and support have limited access for customer tools. Workspace Billing is not among the choices: it is inherited from the organization `billing` role and nobody can assign it manually.

The first two rows are mostly locked. As long as the platform owner is an organization admin, their Workspace Admin role stays fixed and no workspace can drop them. The finance analyst likewise cannot be removed while holding the billing role, and the single permitted edit is an upgrade to Workspace Admin. Any other adjustment for either person begins with changing the organization role.

A matrix like this rests on workspace roles and API keys, and both work differently on Claude Platform on AWS and on Claude Models on Google Cloud (Anthropic managed). Organizations on those platforms should check how access works there before adopting it.